# Questions and answers: which host does Claude Code see for a marketplace?

A `hostPattern` entry in Claude Code's managed `strictKnownMarketplaces` allowlist is a regex tested against a plugin marketplace's host. The host depends on the source type.

**Which host does a `github` source have?** Claude Code matches it against `github.com`.

**And a `url` source?** The hostname is taken from the URL.

**How is a `git` source handled?** The form of the address decides.

| Address form | Example | Host |
| :- | :- | :- |
| With a scheme, such as `https://` or `ssh://` | `https://gitlab.example.com/tools/plugins.git` | `gitlab.example.com` |
| SSH `user@host:path` | `git@git.example.com:tools/plugins.git` | `git.example.com`, between `@` and `:` |
| Any other form without a scheme | `git.example.com/tools/plugins.git` | None |

**What happens to an address with no host?** No `hostPattern` in `strictKnownMarketplaces` matches it. Before Claude Code v2.1.234, the allowlist's `hostPattern` also matched some forms that git doesn't regard as SSH addresses.

**Does the blocklist behave the same way?** It does not. For a `hostPattern` in `blockedMarketplaces`, Claude Code extracts a host from a wider set of forms, so a blocklist entry may match an address that an allowlist entry would not.

**Can a host pattern allow a marketplace on disk?** It cannot, because `file` and `directory` sources have no host. You can list them directly. A `file` entry needs `path` set to the absolute path of a `marketplace.json` file, and a `directory` entry needs `path` set to the absolute path of a directory that contains `.claude-plugin/marketplace.json`:

```json
{
  "strictKnownMarketplaces": [
    { "source": "file", "path": "/opt/acme-corp/plugins/marketplace.json" },
    { "source": "directory", "path": "/opt/acme-corp/approved-marketplaces" }
  ]
}
```